Working in a sprawling monorepo, a platform engineer notices that her assistant now reasons through a problem after opening only a few files. She would prefer it to search more widely before proposing a change.

This matches a default that changed between models. According to Anthropic, Claude Opus 4.7 calls tools less often and reasons more than Opus 4.6, and this produces better results in many cases. Tools here include things like search and file reading during agentic work in Claude Code.

For users who want more tool use, such as more aggressive search or file reading, Anthropic's advice is to provide guidance that explicitly describes when and why the tool should be used. The engineer could write that Opus 4.7 should search for every caller before changing a shared function, because other packages depend on it. That instruction supplies both the when and the why.